**Paths Claude Code can't verify for a Cowork artifact**

A symbolic link along the path, a location beyond the folders connected to the session, or a spelling that could resolve to some other file than the one it seems to name: each of these can leave Claude Code unable to vouch for a local file chosen for an artifact. The list isn't exhaustive. What Claude Code needs to establish is that the file is a regular one within the connected folders. This applies to Cowork sessions that run on your own machine in the Claude Desktop app.